The Feature Flag Pattern template, found in the examples of the plugin-dev toolkit's plugin-settings skill for Claude Code plugins, is a file named `.claude/experimental-features.local.md`. Its frontmatter names the enabled features in a YAML list under `features:`. Two booleans accompany the list: `enabled` and `experimental_mode`. With `experimental_mode` set to false, the template's markdown body describes the state as "stable features only".

```markdown
---
enabled: true
features:
  - ai_suggestions
  - auto_formatting
  - advanced_refactoring
experimental_mode: false
---
```